**Q: As an engineer, I want to know how brand.ai's platform is put together around Claude. What has been published about the architecture?**

Anthropic's case study on brand.ai names two building blocks. The first is Claude's context window, the amount of text that the model can take in at one time, which the case study says allows Claude to process entire brand guidelines at once. It doesn't specify a Claude model version or a window size. The second is a pair of complementary retrieval systems that brand.ai implemented around Claude. One surfaces relevant brand insights, and the other maintains context in conversations. According to the case study, these technical advantages mattered to brand.ai's decision alongside the tone of Claude's writing.